**Checking which skill size limits a device enforces (Claude Desktop on 3P)**

The size limits for skill scanning, the check for malicious skills in Claude Desktop on third-party (3P), depend on the model list and the app version, so an administrator may want to confirm them on a particular device. With scanning turned on there, open **Help > Troubleshooting > Generate Diagnostic Report** and choose **Export to file**. The app saves a `.zip` file that contains `skills.txt`. Both limits appear in that file, in bytes, on the line beginning with `Scan size limits in force:`.